**Q: Invoice agent built on Claude. It must never pay anyone. Which tools do I give it?**

Give it one that requests or queues a payment so that a person can release it later, and withhold every tool capable of moving money. Anthropic recommends this setup for an agent that must never pay, alongside its "Payments, account numbers, and financial records" system prompt block. The block instructs Claude to prepare payment requests and leave the release to a human, and a request-or-queue tool gives Claude a way to do exactly that. The tool list matters because the block is only guidance and enforces nothing. For your invoice agent, Claude queues the supplier payment, and someone on your team releases it.